An administrator testing Claude Desktop on third-party (3P) restricts the folders users may attach with `allowedWorkspaceFolders`, then watches a shell command in a Code session print a file from outside those roots. A Code session's shell commands are confined only by the Code sandbox.

Where the sandbox applies, shell commands can't change most files outside the roots, but they can still read files there. Setting `blockReadsOutsideWorkingDirectories` hides certain locations from those reads.

Where the sandbox does not apply, on Windows devices and on hosts without the sandbox dependencies, the allowlist does not confine shell commands. On those machines, `blockReadsOutsideWorkingDirectories` hides no files from shell commands, and only some commands need approval. The administrator should therefore assess the Windows part of the fleet separately from the machines where the sandbox runs.